**Q: Can Claude tell me which transactions went into a Pine Labs payout?**

Yes, through Pine Labs Payments Assistant, a plugin in the Claude marketplace that connects Claude to a Pine Labs merchant account. Its settlement tracking checks the status of a settlement, the amounts involved, and which transactions make up a given payout. You have two ways to look this up. If you have the UTR, which serves here as the reference for a settlement lookup, you can search by it. Otherwise you can ask across a date range. The settlement tools are read-only: they retrieve and explain the data, and they cannot move funds.